The Upwork plugin is an entry in the Claude marketplace on claude.com. Its tagline reads "Post jobs, hire talent, or find work," and its description opens with the sentence "Connect Claude directly to Upwork." The listing page, at claude.com/marketplace/plugins/upwork, carries an "Add to Claude" link and a list of the plugin's tools.